After each change to his checkout page, Marek reloads the browser, clicks through the form, and types a description of what he sees back into Claude Code. The relay takes longer than the coding.

Giving Claude Code tools that help it complete its goals removes a lot of this back and forth. For someone building web UIs, the tool to add is the Claude in Chrome extension, which has a page in the Chrome Web Store. With the extension installed, Claude Code can control a browser tab and test the UI directly.

Marek installs Claude in Chrome and asks Claude Code to test the checkout form in the browser after making its changes. He still tests the result himself before committing.